**Q: I was given a client ID and secret for an MCP server. How do I use them from TypeScript?**

Create a `ClientCredentialsProvider` from `@modelcontextprotocol/client`, the MCP TypeScript SDK:

```typescript
import { ClientCredentialsProvider } from "@modelcontextprotocol/client";

const provider = new ClientCredentialsProvider({
  clientId: "my-service",
  clientSecret: "s3cr3t",
  expectedIssuer: "https://auth.example.com",
});
```

`expectedIssuer` pins the authorization server that provisioned the credentials, so the client won't send them to a different one that the MCP server advertises. Pass the provider to `StreamableHTTPClientTransport` as `authProvider`, and the SDK obtains and refreshes tokens. The secret above is a placeholder. A real one is a long-lived credential, so keep it in a secrets manager and out of source code, and rotate it regularly and right after any suspected compromise.